The `/sprint-planning` skill in Anthropic's product-management plugin (repository anthropics/knowledge-work-plugins) includes two tables for risks and dates in its sprint plan template. The risks table pairs each risk with its impact and mitigation:

```markdown
| Risk | Impact | Mitigation |
|---|---|---|
| [Risk] | [What happens] | [What to do] |
```

The key dates table lists four events: sprint start, mid-sprint check-in, sprint end / demo, and retro (the retrospective).